**True or false: five claims about custom tools in Claude Managed Agents**

Custom tools are the ones your application executes after the session emits `agent.custom_tool_use`. The event's `evaluated_permission` field says whether a call is allowed or needs approval (`ask`).

**1. "Every `agent.custom_tool_use` event has `evaluated_permission`."**
False on two platforms. With Amazon Bedrock or a self-hosted Claude Managed Agents server, the field is absent unless `permission_policy` is set on one or more of the agent's custom tools.

**2. "A session with three blocking calls moves on when the first is answered."**
False. It continues only when all blocking calls are resolved. Async tools behave differently: the session can stay `running` while they are pending.

**3. "After I approve a call, it's safest to pause all work until the server echoes my `allow`."**
False. The echo on the stream should gate the approved call, but the server can delay it for calls that came earlier in the turn. Answer those earlier calls without waiting.

**4. "If a call still says `ask` after I reconnect to a paused session, it may already be approved."**
True. Approval doesn't change what the call shows. Look through the session's events for your `user.tool_confirmation`, and if you already approved the call, send just its `user.custom_tool_result`.

**5. "When a read of my agent differs from what I submitted, the agent needs an update."**
Not necessarily. A read can contain fields and default values that you never supplied. Limit the comparison to the fields you set.